**Choosing a key when an enterprise has linked organizations**

In a Claude Enterprise setup with several linked organizations, the key that changes a plugin's installation settings has to be created in the organization holding that plugin. For a pilot-group rollout, a single key from that organization can cover both the group lookup and the Plugins API writes, or a second key from there can handle just the writes. The constraint comes from `write:plugins`, which is limited to its key's own organization. Looking up groups requires `read:rbac_groups`.